An asset manager named Bertrand pulls a laptop from a drawer where it has sat unused for two months. The company's Claude Code settings keep local session data for 30 days, so he expects it to be gone, yet the files are still there.

The Claude Code HIPAA settings example README in the anthropics/claude-code repository warns that data can outlive the retention period. That period is set by `cleanupPeriodDays`, 30 days in the example `settings-hipaa.json`. Cleanup runs only when Claude Code runs, so a computer where it never starts never sweeps. Cleanup also never deletes auto memory, however much time passes. The README points to two documentation pages: "Check the retention sweep" shows how to confirm that each computer runs it, and "Manage local session data" covers what to delete when a developer leaves.